**What a customer's administrators need to control**

A customer that runs several Claude organizations has several issuers of identity assertions, one per organization, which is why a connector's product does well to accept more than one trusted issuer URL. The field for setting and removing those URLs must insist on `https` and permit Claude issuer URLs. Alongside it sit a workspace-level on/off switch and, where the product has tenant IDs, a copyable tenant ID. Only administrators of that customer's workspace get access. Together these are the admin settings for Enterprise Managed Auth, offered on Claude Team and Enterprise plans.